**How many files and repos can one Managed Agents session take?**

I've got about 1,200 CSVs to analyze, plus a frontend repo and a backend repo. Can all of that go on a single session, or is it one repository each?

**Answer:** The repositories fit and the files don't. Claude Managed Agents (beta) allows a maximum of 999 file resources per session, where a file resource is a `resources` entry of `type: "file"` that references an uploaded file by `file_id`. Attaching 1,200 CSVs as individual file resources exceeds that cap, so you would have to reduce the count or divide the files between sessions.

A session is not restricted to one repository. Multiple GitHub repositories per session are supported, so the frontend and backend can both be attached.